**`client.on` and `client.off` in the Zoom Video SDK for Web**

`client.on` registers an event listener in the Zoom Video SDK for Web, and `client.off` removes one. The first takes an event name and a callback that receives the event's payload. The second takes the event name and the handler function to remove. The event-handling guide in the Zoom plugin, a partner-built Claude plugin, gives the pattern as follows, with `'event-name'` standing in for a real event such as `'connection-change'`.

```javascript
// Register event listener
client.on('event-name', (payload) => {
  // Handle event
});

// Remove event listener
client.off('event-name', handlerFunction);
```